No status update should reach a law school clinic's client until it has been reviewed under the clinic's supervision protocol, whether queue, flag or lighter-touch, and stripped of every internal review label such as `[AI-ASSISTED DRAFT]` or `[VERIFY]`. Sending counts as a consequential action, so it is gated by the workflow recorded under `## Supervision style` in the plugin's CLAUDE.md config. A Part 0 role check backs that up by confirming a licensed supervising attorney owns the setup. These pre-send conditions are set by the `status` skill in Anthropic's legal-clinic plugin (anthropics/claude-for-legal).